**The core evaluation pipeline as a foundation**

The core evaluation pipeline in the Claude Academy course "Building with the Claude API" takes a dataset of test cases, processes it through Claude, and collects structured results. Although simple, this design is the foundation of most AI evaluation systems and covers the majority of what an eval pipeline does. The complexity lies in three areas of detail: better prompts, sophisticated grading, and performance optimizations. Of these, the grading system is the major missing piece once the basic pipeline runs.